**Hiding tool activity in the Claude Code VS Code chat**

Users of Claude Code in VS Code can tuck tool activity behind a per-turn summary that expands on demand, while a live indicator still shows a running tool. Pressing `Ctrl+Alt+F` toggles this, as does a toggle in the chat menu or the "Claude Code: Toggle Focus view" command. The feature, introduced with Claude Code 2.1.221 (August 4, 2026), is called Focus view.